A museum's events team has a booking routine so particular that nothing ready-made for Claude Cowork covers it. The team's technical member asks whether they can package it themselves, and what that package would consist of.

They can. When a team has a workflow that doesn't exist as a Claude Cowork plugin yet, it can build one. A plugin is a folder, and it can include four kinds of content:

- skill files, which are Markdown with instructions
- slash commands
- subagents, for specialized tasks that need their own context and tool permissions
- a manifest listing any MCP servers the plugin depends on

For the booking routine, the written steps would go into a Markdown skill file. If the routine relies on integrations with outside apps, the manifest is where the MCP servers are listed.